Every job with saved notes fails in a C# developer's parking-permit assistant, and the log reads `the work item carried no sessions token`. Her code claims each job in one place and hands only some of its fields to the part that runs it.

In Claude Managed Agents (beta), each work item carries a per-session `secret` (`Secret` in C# and Go). When that value doesn't reach the self-hosted worker, the worker logs this line and the work item fails. Go reports it as the `ErrSessionMemoryNoToken` error.

There are two causes: the code didn't forward the secret, or memory stores on self-hosted sandboxes aren't enabled for the organization. Her fix is to pass the work item's `Secret` along to the worker. If a worker that polls and runs sessions in a single process still logs the line, contact support.